**Bearer token setup for Claude Desktop on 3P with Amazon Bedrock**

The bearer token approach (`inferenceBedrockBearerToken`) lets Claude Desktop on 3P, the app configured for third-party inference, authenticate to Amazon Bedrock with an API key. Devices need no preparation. An administrator generates the key in the Amazon Bedrock console and places it in the managed configuration. The IAM principal behind the key must be allowed the `bedrock:CallWithBearerToken` action. If it isn't, the key is still created, but requests return an authorization error.